**I created a Claude Managed Agents agent with effort as the string "high", and my test comparing the request to the response failed. The model part came back looking different. Did something go wrong?**

Nothing went wrong. The response to an agent create or update call in Managed Agents differs from your request in two expected ways. It echoes `effort` in object form, and it fills in any `model` fields you omitted with their defaults.

Suppose you send this as `model`:

```json
{"id": "claude-opus-5-6", "effort": "high"}
```

The response shows the effort as:

```json
{"type": "high"}
```

Update the test to read the level from the `type` key of the returned `effort` object, and allow for `model` fields in the response that your request never included.